# Worked example: a Git and Docker helper for Claude Desktop

A developer wants teammates who use Claude Desktop to work with Git repositories on their laptops and with the Docker installation on the same machines. The team has no servers to host an integration, and the developer wants installation to take one step.

**Choosing the format.** The two candidates are a remote connector and an MCP Bundle (MCPB), a `.mcpb` package that contains a local MCP server. Direct filesystem access for code editing and Git operations is a reason to choose MCPB. Integration with locally installed tools, including Docker, IDEs, and databases, is another, and the same reasoning would cover hardware integration or desktop application control. The bundled server runs on each teammate's laptop over stdio (standard input and output), which puts local files, installed tools, and systems behind the firewall within its reach.

The remaining wishes point the same way. MCPB gives a one-click install with a bundled Node.js runtime and no dependencies to manage. It also avoids cloud infrastructure, VPN configuration, and firewall rules.

**Building it.** The developer begins by installing the MCPB CLI:

```bash
npm install -g @anthropic-ai/mcpb
```

Next comes the server, written as a stdio MCP server with the MCP SDK package `@modelcontextprotocol/sdk`. Two commands then generate the manifest and create the bundle:

```bash
mcpb init
mcpb pack
```

A double-click on the resulting `.mcpb` file installs it in Claude Desktop, where the developer tries out the Git and Docker functionality. Before sharing the file with teammates, the developer reviews the testing and best-practices guidance in the MCPB README.